**Unapproved mailbox access or a failed sign-in**

A mailbox that nobody has approved for access yet, or a sign-in that went wrong for another reason, can make the setup screen of Claude for Outlook (Anthropic's add-in for the Outlook inbox and calendar) display "Couldn't connect to Microsoft Graph". Because the wording covers both causes, Retry comes first. Complete any Microsoft sign-in window that appears. A window saying "Need admin approval" means the next move belongs to a Microsoft 365 administrator, who approves access for the whole organization.